`stop_sequences` is an optional array of strings in the Claude Messages API request body, listing custom text that causes the model to stop generating.

```json
{"stop_sequences": ["END", "###"]}
```

If the model encounters one of these strings, the response's `stop_reason` is `"stop_sequence"`, and the response field `stop_sequence` contains the string that matched. When the model instead completes its turn naturally, `stop_reason` is `"end_turn"`.